No configuration solved tau2-bench airline task 7, so it was excluded from the demo set. The tasks that were kept split as 5, 5, 8 and 2: five hard-but-solvable ones (0/3 for Haiku, 2-3/3 for Opus at high effort), every one of the five where Haiku passed 1 of 3 trials, every one of the eight where it passed 2 of 3, and two easy anchors. The sweep runs `claude-haiku-4-5` as Haiku and `claude-opus-4-7` as Opus. Together these groups form the 20-task subset used in Anthropic's Picking the Right Model workshop.